**Q: Quick one. Permission name for `POST /v1/webhooks/{id}/regenerate_signing_secret`, Claude Platform on AWS?**

The AWS IAM action is:

```text
aws-external-anthropic:RotateWebhookSecret
```

Grant it to whichever principal regenerates a webhook's signing secret. Its verb is `Rotate`, so the wildcards `aws-external-anthropic:Create*`, `Update*` and `Delete*` do not match it. That matters most when you write denies on Claude Platform on AWS: a policy whose only denies are those three patterns still permits secret rotation. To stop a principal from regenerating signing secrets, add `RotateWebhookSecret` to the deny by name.